**Q: None of my threads are working, so the Claude Managed Agents session has to be `idle`, right? My Go client still reads running.**

Not necessarily. In Claude Managed Agents (beta), the session `status` (`Status` in Go and C#) aggregates all agent activity, and two things can make it `running`. The first is any single session thread that is `running`. The second is a workflow run that is still running, which can keep the session at `running` even while none of the run's threads is working. If your session has a workflow run, check that first.

The session is `idle` when no thread is working and a thread is waiting on your client.